**Decision guide: should your code run the agent loop?**

Suppose a team is planning two projects with Claude. One is a support assistant that has to check every step against its own business rules. The other is a research job that runs for a long time in the background. Anthropic has a different product for each shape of work.

*Pick the Messages API when you want control.* It gives direct prompting access to the model and is best for custom agent loops and fine-grained control. The support assistant belongs here.

*Pick Claude Managed Agents when you want the harness supplied.* It is a pre-built, configurable agent harness that runs in managed infrastructure, and it is best for long-running tasks and asynchronous work. The research job fits this description.

Choosing the Messages API brings two duties:

1. **You carry the history.** The API is stateless by default, so every request includes the full conversation in `messages`.
2. **You return Claude's turns intact.** After each response, append its `content` to `messages` as an `assistant` message without editing it, and then append the next `user` message. That `content` may include `thinking` and `tool_use` blocks. While tool use is under way, those blocks have to be sent back exactly as they arrived.

The team should also check where the assistant will be hosted. The Messages API is stable on the Claude API, Amazon Bedrock, Amazon Bedrock (bedrock-runtime), Claude Platform on AWS, Claude Models on Google Cloud in both its Anthropic managed and Google managed forms, and Microsoft Foundry.